A newsroom's archive-search tool runs over an MCP tunnel in Claude Enterprise, with a server certificate that the IT team supplied. The certificate authority (CA) behind it has to be replaced. A developer proposes a shortcut: reuse a CA that already signs certificates for other internal services, and drop its file into the folder with the old one.

The replacement procedure asks for something different. The team creates the new CA in its own certificate system, as a self-signed root CA that meets all of the tunnel's CA certificate requirements. That CA is dedicated to the tunnel. Its certificate is saved under the name `ca.crt` in a new directory.

Later steps rely on this file: the CA is added to the tunnel with an Owner, and the new `ca.crt` is used to check the renewed server certificate on each install.